While drawing a storage diagram for a recipe-planning assistant, a developer wonders what happens to each conversation after the user closes the app. She had assumed that the history disappears once the agent stops replying.

On Claude Managed Agents (beta, header `managed-agents-2026-04-01`), that assumption is wrong. A session is a stateful resource, and its transcript persists until you delete it. If she wants old conversations gone, her application has to delete them.

The status for zero data retention (ZDR) should go on the diagram too. Managed Agents is not eligible for ZDR, with one exception: self-hosted Managed Agents under Legacy ZDR. Both parts of that exception matter, since it names self-hosted use and Legacy ZDR together.